Cost and run time can climb in a Claude Opus 5 agent when small jobs get handed to helper agents. Such handoffs are worth it only for large, truly independent tracks of work, and Claude Opus 5 reaches for them more readily than earlier models did. If the harness running the model allows helper agents, either describe in the prompt the situations that justify launching one, or set a fixed, deterministic cap on the number that can be started. Both measures control subagent spawning.